A school principal has back-to-back appointments, and a bare title and start time on his phone would not help him much. What he needs is the handful of points that matter for each one, picked out for him.

Claude's Home Screen widgets, which Anthropic announced in beta on December 14, 2026, can do more than display data, because a widget can itself use Claude. Anthropic's example is a widget that uses Claude to pull out what a user needs to know for a meeting.

The principal can ask Claude for a Home Screen widget with his next meeting and what he needs to know for it. The requests that the widget then makes to Claude count toward his plan's usage limits, even when the Claude app is closed.